**Four Tool Groups in the La Growth Machine Extension Compared**

The La Growth Machine extension for Claude connects the La Growth Machine sales outreach platform to Claude through tools, the named operations that Claude can call. Sorting the tool names by subject makes them easier to compare. Four of the groups appear here.

| Group | Count | Tools |
|---|---|---|
| Campaigns | 3 | `list_campaigns`, `get_campaign_stats`, `get_campaign_messages` |
| Audiences and leads | 5 | `get_audience`, `get_audience_leads`, `create_audience_from_linkedin_url`, `get_lead_logs`, `get_lead_conversations` |
| Reading and finding conversations | 5 | `get_conversation_messages`, `get_conversations_to_reply`, `get_unread_conversations`, `get_favourite_conversations`, `search_conversations` |
| Identities and members | 3 | `list_identities`, `save_identity_preference`, `list_members` |

The verbs that open the names differ from group to group. Campaign tools begin only with `list` or `get`. Conversation-reading tools begin with `get`, apart from `search_conversations`. In the audience and lead group, four names start with `get` and one starts with `create`, namely `create_audience_from_linkedin_url`. Among identity and member tools, two start with `list` and one, `save_identity_preference`, starts with `save`.

Some names are easy to confuse. `get_campaign_messages` belongs with campaigns, whereas `get_conversation_messages` belongs with conversations. `get_lead_conversations` sits in the lead group even though it mentions conversations. Spelling matters as well: `get_favourite_conversations` is written with "favourite", the British form.